**How an intruder could read requests through a Claude Enterprise tunnel**

Reading an organization's requests becomes possible for an attacker who operates a proxy that Anthropic trusts. Running such a proxy takes a connect token plus the private key of a certificate, taken from the stack that runs an MCP tunnel on the organization's cluster or host. In Claude Enterprise, the procedure for this situation is the MCP tunnel compromise response, which shuts down the affected tunnel and puts a replacement in its place.